**After I connect Amplitude in Claude Tag, I'll get to switch it on channel by channel, right? I only want the growth team using it at first.**

It doesn't start switched off. In Claude Tag, the first credential you add for a service from the **Claude's connectors** tab, Amplitude included, is on in every workspace and channel the moment it's saved. On the **Sign in to Amplitude as Claude** route, the save happens when the sign-in completes, so there's no pause afterward to narrow things down. If only the growth team's channels should have it, work out where the connector applies before you click **Sign in with Amplitude**. Otherwise members of every channel can ask Claude to use it right away.